**`ok.Message.Content` isn't a string**

*`TryPickSucceeded` gave me `ok` for a batch item. I expected the content to be Claude's answer as a string, but it's a collection. C# SDK. How do I unwrap it?*

The content is a list of blocks, and the text lives in the `TextBlock` ones. For a successful Message Batches result in the Anthropic C# SDK, `item.Result.TryPickSucceeded(out var ok)` returns true and `ok.Message` holds the message. Unwrap each block through `.Value`, keep the `TextBlock` instances, and read `.Text`:

```csharp
if (item.Result.TryPickSucceeded(out var ok))
{
    foreach (var text in ok.Message.Content.Select(b => b.Value).OfType<TextBlock>())
    {
        Console.WriteLine($"{item.CustomID}: {text.Text}");
    }
}
```

Here `item` comes from `client.Messages.Batches.ResultsStreaming(batch.ID)`. `Select` and `OfType` need `using System.Linq;`.